`APIError`, a property of `Anthropic` in the Claude TypeScript SDK, catches error events in a stream, error responses, and connection failures before a response, but not a dropped stream. Its `status` lets you handle an HTTP status with no dedicated class, such as 402. `APIConnectionError` covers every connection failure before a response arrives, including a client timeout. `APIConnectionTimeoutError` is the class for that timeout, where the SDK stopped waiting.